**Compliance API coverage of Claude Science (beta)**

The Compliance API, when enabled on an Enterprise plan, gives the organization two things for Claude Science: a record of changes to Claude Science settings, and its own read-only transcripts of members' Claude Science sessions. This coverage is in beta. Not every session is captured; sessions in organizations with HIPAA compliance enabled are among those left out. Enterprise access to the standalone Claude Science desktop app ended on January 8, 2027, and Claude Science is now in Claude.